A product manager received two copies of his daily standup digest the week after IT set up his new laptop. He had kept using the old one at home. His administrator had copied his Claude Desktop on third-party (3P) data to the new device, and the copy includes scheduled tasks. While the old device stays in use, its enabled scheduled tasks run on both devices.

The last step of a copy prevents this: retire the old device, or turn off its scheduled tasks in Claude Desktop there. He keeps the old laptop, so he turns them off on it. He also recalls a digest arriving at an odd hour on the first day. Any scheduled task that recently missed a run runs once, soon after launch on the new device.